**Claude for Manufacturing (plugin)**

Claude for Manufacturing is a plugin in the `anthropics/claude-plugins-official` GitHub repository. It contains twelve skills for plant work, including quoting make-to-order jobs, writing nonconformances and 8Ds, diagnosing breakdowns and reporting the morning numbers. Its README describes it as a reference implementation that is not actively maintained or monitored and does not accept contributions, provided "AS IS, without warranty." According to the README, eleven of the twelve skills work with no connectors, because scheduled exports such as a folder of CSVs are enough to run them.